The Primary Owner of an architecture firm's Claude Team plan, Ingrid, wants the look that her colleague Samir put together to be the preselected choice whenever staff start a deck. She can't yet make it the standard.

Samir's work is a design system in Claude Artifacts: colors, fonts, and components captured once and applied by Claude to new decks and designs. On Team and Enterprise plans, a design system must be shared with everyone in the organization before it can be set as the organization default, and sharing someone else's requires an invitation from its creator. The order is:

1. Samir invites Ingrid in the Share dialog at the highest access level.
2. Ingrid, as an Owner or Primary Owner, shares the design system with everyone.
3. Ingrid sets it as the organization default.